**Telemetry variables on a Claude Code self-hosted runner**

Telemetry variables for a Claude Code self-hosted environment (public beta on Team and Enterprise plans) belong on the runner process, the program that executes Claude Code cloud sessions on your own hosts. The session child processes under that runner send operational telemetry to Anthropic unless you turn it off. After the runner applies the environment variables that the server provides, it re-asserts the telemetry variables you set. As a result, the operator's telemetry setting takes precedence over the server's.